**When a Zoom webhook's meeting ID differs from the API response**

A Zoom integration may get a unique meeting ID back when a meeting is created and then see webhook events pointing to another identifier. This happens when the user created the meeting with their own personal ID: webhooks keep referring to that ID. For such meetings, the personal ID is also the value to send to API endpoints. Zoom's name for it is the Personal Meeting ID (PMI), and this behavior is set out in the API Architecture guide of the partner-built Zoom plugin in anthropics/knowledge-work-plugins.